**Reordering the chart from worst to best**

*A smooth rising line would look great on my Claude API eval hillclimb page, so I thought I'd sort rounds by score and maybe extend it with a projection. I assumed a chart was mandatory anyway.*

No chart is required on an extra results page; the variant table and the per-case table are the needed parts. If you draw one, it plots only what was tried each round, in order. That rules out sorting the rounds by score, and it rules out a projected point, since nothing was tried there. The page also loads nothing from the network, so CDN scripts, fonts and images are unavailable, and any image has to be inlined as a `data:` URI.